**Components of synced plugins in terminal sessions**

A synced plugin is one turned on for your claude.ai account that Claude Code loads as `<name>@synced`. In a Claude Code terminal session, five kinds of its components all load: skills, agents, hooks, MCP servers, and LSP servers. Claude Code gives the plugin the same trust as a marketplace plugin that you installed yourself.